**Q: How did Asana's executives track shaky renewals before an agent did it, and what was wrong with that?**

Chief Customer Officer Josh Abdulla used to produce a weekly at-risk renewals briefing for the executive team. It drew on updates from customer success managers (CSMs), who flagged at-risk renewals and updated accounts as conditions changed. With thousands of customers globally, the volume of updates made it impossible to stay current without a dedicated person synthesizing them. That work was tedious, and it left the process reactive. In Anthropic's September 29, 2026 article on Asana, Chief Product Officer Arnab Bose put it this way: "Josh knew about problems when leaders told him, not when the data first showed it."